**`CLAUDE_CODE_FILE_READ_MAX_OUTPUT_TOKENS`**

`CLAUDE_CODE_FILE_READ_MAX_OUTPUT_TOKENS` overrides the default token limit that Claude Code applies to file reads. That default is at least 25,000 tokens. The variable is useful when larger files need to be read in full. A read that Claude makes with the `allow_large` parameter can go past the limit when the context window has room. The `50000` below is an example value.

```bash
export CLAUDE_CODE_FILE_READ_MAX_OUTPUT_TOKENS=50000
claude
```